A wealth management strategist once received a finished peer valuation sheet and discovered at the end that the inputs covered mismatched periods, so everything built on them had to be redone. He wants checkpoints next time.

Step-by-step verification with the user is written into the comps-analysis skill in Anthropic's anthropics/financial-services repository, which builds comparable company analyses. Claude is told not to build the entire sheet end-to-end and then present it, so that errors are caught early. After setting up the structure, it shows the header layout before filling data. After entering raw inputs, it shows the input block and confirms sources and periods before building formulas. Once the operating metrics are built, it shows the calculated margins for a sanity check before moving to valuation. Finally, it shows the valuation multiples and confirms they look reasonable before adding statistics.